**How to build a full model inventory, including retired models, with the Claude API**

This procedure uses the beta List Models endpoint, `GET /v1/models`, to collect models in every lifecycle stage.

**1. Ask for each stage by name.** Without a filter, the endpoint returns `active` and `deprecated` models only. A `retired` model shows up only if `retired` is requested explicitly through the `lifecycle[]` query parameter, which accepts up to 3 values and matches models in any of them.

**2. Choose a page size.** `limit` can be anything from 1 to 1000 and is 20 when left out.

```bash
curl -g 'https://api.anthropic.com/v1/models?lifecycle[]=active&lifecycle[]=deprecated&lifecycle[]=retired&limit=100' \
    -H 'anthropic-version: 2026-10-21' \
    -H "Authorization: Bearer $ANTHROPIC_API_KEY"
```

The `-g` flag keeps curl from treating the square brackets as a pattern. The `anthropic-version` header shown here is optional, as are `anthropic-beta` and `anthropic-workspace-id`.

**3. Follow the cursor.** A cursor is an object ID that marks a position in the list. While `has_more` is true, repeat the request with `after_id` set to the response's `last_id`, which returns the page immediately after that object. To move backward, set `before_id` to `first_id`, which returns the page immediately before it.

**4. Record the stage and the dates.** Each model's `lifecycle` field holds its current stage: `active`, `deprecated` or `retired`. The `deprecated_at` field is an RFC 3339 datetime for the most recent deprecation. It is filled in for `deprecated` and `retired` models and stays `null` while a model is `active`. The release time is in `created_at`, also RFC 3339. When the release date is unknown, `created_at` may hold an epoch value, which the inventory should not present as a real launch date.